Wanting the thoroughness of `xhigh` or `max` effort without unrequested review afterward is a matter of prompting Claude Sonnet 5.5. In coding tests at `max`, one instruction ended the launching of reviewer subagents and cut session cost by roughly a third while quality stayed the same. The main agent still began its own review rounds at times, only less often. That instruction goes in the system prompt:

```text
When the work the user asked for is done and its checks pass, stop and report. Don't start extra rounds of review or hardening on your own, and don't launch reviewer subagents unless the user asked for a review. If you think a deeper review is worth doing, say so at the end.
```